**Q: So the Bright Data plugin only fetches data, and it's no help if I want Claude Code to write integration code against Bright Data's APIs?**

That's mistaken, because the plugin also supports writing integration code. It includes background skills that provide best-practice references for five Bright Data offerings: the Web Unlocker, the SERP API, the Web Scraper API, the Browser API and the Python SDK. According to the plugin's Claude marketplace listing, these references ensure that the Claude Code agent writes correct, efficient integration code. The Bright Data plugin also has a scraper builder skill, which guides you through a 6-phase workflow for creating production-ready scrapers.